**Q: So our marketing team is itching to start teasing the new brand, but the trademark first pass from the ip-legal plugin turned up a few lookalike names. What does the skill say has to happen before we move?**

A lawyer has to look first. When `/ip-legal:clearance`, the trademark triage skill in Anthropic's claude-for-legal repository, finds similar marks in the databases it searched, it states that attorney review is required before adopting, filing or marketing the mark. Marketing is on that list, so the teaser campaign waits as well. Often the next step is a full professional search, whose purpose is to find everything the triage missed. The skill describes such a search as covering TESS, state registries, common law sources, international registries, domain and social, and trade dress and design marks where relevant.